### Where's the control that cuts off a compromised tunnel?

*I'm an Owner in Claude Enterprise and the engineer just told me to shut our MCP tunnel off. Where do I click?*

Open **Organization settings > Tunnels** (https://claude.ai/admin-settings/tunnels), open the tunnel's three-dot menu, and select **Archive**. That closes the tunnel's connections. Tell the engineer afterward. If the tunnel is already archived, there's nothing to click. Archiving is permanent.

Pause first if the only thing that could be compromised is an Owner's account. In that case, check each tunnel before archiving anything, and archive only a tunnel with an unknown certificate or token. If no tunnel has one, stop there and tell the engineer.